**Avoiding a prompt every time a plan is ready**

When Claude finishes presenting a plan in Claude Code, it asks to proceed and an approval dialog appears. A hook can answer that dialog by printing an allow decision that passes the tool's input back as `updatedInput`:

```bash
jq -c '{hookSpecificOutput: {hookEventName: "PermissionRequest", decision: {behavior: "allow", updatedInput: .tool_input}}}'
```

Register this command in `~/.claude/settings.json` under the `PermissionRequest` event, escaping the inner double quotes inside the JSON string. To leave all other prompts untouched, set the matcher to the name of the single tool behind that request, `ExitPlanMode`.